"Skills" is the name that OffDeal, an AI-native investment bank, gives to the modular capabilities it builds for Archie, its general-purpose agent on the Claude Agent SDK. Each skill is a self-contained set of instructions, and Archie can combine skills and apply them flexibly. According to Anthropic's case study, the team now builds skills in place of hardcoding each workflow. Buyer sourcing and branded presentations are two capabilities OffDeal built this way.